**I assumed Claude passes the user's identity to my connector in its authorization request. Isn't that what `idp_hint=claude` gives me?**

No. `idp_hint=claude` tells your authorization server that the person selected **Continue with Claude**. To learn who the person is, your server sends its own sign-in request to `auth.claude.com`.

That request is an authorization code flow with PKCE, part of an OpenID Connect sign-in where Anthropic is the provider. The person approves the request at `auth.claude.com`, your server receives a code, and it exchanges that code for a signed ID token. All of this runs inside Claude's request to your server. Sign-in with Claude for MCP connectors is in beta and is for remote connectors with a Verified listing in the Connectors Directory.